When you need the API page, the Git providers page, or Capabilities in Claude's Organization settings, and your Team or Enterprise organization has the new menu, they share one section. Data and privacy is there as well, along with Organization and access and further pages meant for your entire organization. That section is named Organization, and selecting its name displays the pages you had before.